**What's the setup for CVP on Google Cloud Agent Platform? I linked my project and figured that was it.**

Linking is only the first of four steps for the Cyber Verification Program (CVP), and you repeat all four for each project:

1. In Anthropic's Verification Portal, open Linked accounts and link the project.
2. Under Programs, turn on your tier.
3. In Model Garden, open the Claude model and accept the Advanced AI Safety Addendum.
4. Turn on data sharing by setting `dataSharingEnabledProvider` to `ANTHROPIC` through Google's `setPublisherModelConfig` API.

The data sharing step isn't a one-time switch. It has to be done for every model and every location you use, so two Claude models in the same project each need it.